`networking` is the block that carries the network policy of a Claude Managed Agents environment. Its deny-by-default form, with every opt-in field present, looks like this:

```json
{
  "networking": {
    "type": "limited",
    "allow_package_managers": true,
    "allow_mcp_servers": true,
    "allowed_hosts": ["api.example.com"]
  }
}
```

The fields `allow_package_managers`, `allow_mcp_servers` and `allowed_hosts` are all optional. They open package registries, the agent's configured MCP server endpoints and named hosts respectively. Leaving out either boolean keeps it at `false`.